**Who shared a skill, when, and by which route**

If a share caused a Claude skill to turn on automatically, the Claude Compliance API (`GET /v1/compliance/activities`) can report the details. The sharer is in `shared_by_user_id`, and the moment of sharing with the member or their group is the date-time in `shared_at`. The route is in `shared_via`: "group" means one of the member's groups received it, "direct" means the member did, and "unspecified" is also possible. The skill itself may be described by `skill_id`, `skill_name` and `skill_version`. All six are optional fields of `claude_skill_auto_enabled`.